**Does my advisor in Claude Managed Agents have to be strictly stronger than the agent's model? And when would I learn that a combination is bad, only once a session runs?**

Strictly stronger is not required, and you find out earlier than that. Managed Agents (beta) checks the pairing when you save the agent, and it returns a 400 for an invalid combination. Two conditions apply to the advisor, the model that the primary thread consults mid-turn. First, the advisor model must meet a minimum capability bar. Second, the agent's own model must not be more capable than the advisor, which means models of equal capability can pair. The valid pairs mirror the executor-advisor table of the Messages API advisor tool, where the executor is the model doing the work.